Moving between the Claude API, Claude Models on Google Cloud (Anthropic managed) and Claude Platform on AWS does not change whether a developer can control which tool calls an agent may run. All three offer that control for all models, and all three offer it in beta. In Claude Managed Agents the feature goes by the name permission policies.